Finding a product, or finding where catalog data is incomplete, can start from a SKU, an attribute value or missing data. These are the three ways of looking that the Merchkit plugin for Claude lists under its ability to search and inspect a catalog. The lookup covers products, variants, images, vendors and categories, as Merchkit's listing in the Claude marketplace describes it.